A developer working through the Claude API, or a company on a usage-based Claude Enterprise plan, can work out the cost of Fable by looking at Anthropic's API pricing page, which shows current per-model pricing. Standard API rates are what both groups pay. That billing rule covers access to Claude Fable 5.2, Claude Fable 5.1, and Claude Fable 5.